**Claude could fetch a document with a tool anyway, so what do I gain by putting MCP resource content in the prompt?**

Efficiency is the key advantage. A resource in MCP (Model Context Protocol) is data that a server exposes so your code can read it through the MCP client and include it directly in a prompt. When you do that, Claude receives the document content immediately. It does not have to make additional tool calls to access the information.

Take a user who references "@report.pdf" in the Claude Academy example application. Selecting the document adds its contents to the prompt, so the text is already in front of Claude when the request arrives and no separate retrieval step through a tool is required.